**Q: Building a CI check for lost thinking blocks on Claude Fable 5.2. Should it parse responses or look at our outgoing requests?**

Start with the outgoing requests. Under preserved thinking, each `thinking` block's signature on Claude Fable 5.2 records the system prompt, tools and messages that came before it, so an edit to earlier history invalidates later blocks. The primary detector is a diff of consecutive requests, which the `prefix_diff.py` script from the preserved-thinking migration workflow performs. It reads only what your harness sent, so it works whatever shape the response takes. The Claude API's response surfaces (the `input_transformations` field, a diagnosis header when present, and the 400 text in `error` mode) then confirm and explain what the diff found.